Six areas of plant work are covered by twelve skills in one Anthropic plugin. Sales work goes to `customer-inquiry-intake` and `quote-build`, and quality work to `ncr-writeup` and `root-cause-capa`. The supply chain has a single skill, `supplier-quote-request`. Operations are handled by `breakdown-diagnosis` and `daily-production-report`, while design is handled by `design-space-explore` and `trade-study-report`. A Core group of three, `data-consolidate`, `onboarding` and `custom-connector`, completes the set. The plugin organized this way is Claude for Manufacturing.